To stretch small laptop drives, a city IT coordinator compresses everything in users' local application data folders, and a second policy encrypts files there. She is about to add Claude Desktop for Claude for Government to these Windows laptops and wants to avoid surprises.

One folder needs an exception: `%LOCALAPPDATA%\Claude-3p`. It should be left out of NTFS compression policies and out of Encrypting File System (EFS) policies. Either kind of policy can keep Claude Desktop's virtual machine from starting. That virtual machine is where Cowork, the agentic workspace in Claude Desktop, runs the shell commands Claude issues, and Advanced file analysis in Chat uses it as well.

She edits both policies so that neither compression nor EFS reaches `%LOCALAPPDATA%\Claude-3p`, and then goes ahead with the deployment.